**Big fixture file, odd warning**

*I added a huge sample log to a plugin and validation now says `marketplace_sync_plugin_not_scannable`. Does that prove scanning is turned on for us?*

It proves nothing about your settings. The Claude Enterprise Plugins API puts this warning in a marketplace validation report whether or not your organization scans plugins. It is validation's estimate that the plugin's files are too repetitive for the content scan, and a log or data file is often the cause. Removing or shortening the repetitive file is the fix.

Because it is a warning, it does not turn `valid` to `false`. It is also an estimate and can miss cases: a scan can end `errored` for a plugin whose report never carried this warning.